**Q: Is there a cap on how many emails land in "Needs you" with the Small Business plugin?**

There is a target, not a hard cap. The triage rules for the inbox-manager skill in Anthropic's Small Business plugin aim for five items where possible in "Needs you," the bucket of mail that requires the owner's personal action. When eight items qualify, all eight get listed. Twenty is read differently: a count that high means the threshold is wrong, and the fix is to tighten the triage instead of handing the owner a longer list.